Drivers message a ride-hailing company's support assistant day and night, and a minute rarely passes without a request. Every request shares one long policy prompt. A developer proposes an extra call that loads this prompt ahead of time, expecting faster replies.

That call would be a pre-warm of the Claude API prompt cache: a `max_tokens: 0` request that writes the shared prefix at its `cache_control` breakpoint. With this traffic it should be skipped. A cache entry lasts for its TTL (time to live), 5 minutes by default. When traffic is continuous, with requests no more than the TTL apart, the first real request warms the cache and every subsequent one hits it. A separate warm call is then a pure extra write.

Pre-warming on a schedule matters only when gaps between requests exceed the TTL.